**Routing rules: where each kind of traffic goes when you adopt Enterprise Frontier Safeguards**

Enterprise Frontier Safeguards (EFS) is a beta feature. On Claude Platform on AWS, sorting traffic for it involves two boundaries: the workspace and the organization.

**Rule 1. Traffic that should have EFS goes to a new workspace.** Create one for the purpose even when you already have several. The Default Workspace is excluded outright and can't use EFS.

**Rule 2. Traffic that shouldn't have EFS goes to a different workspace.** EFS reaches all requests and all models inside a workspace where it is on. Separate workspaces are the way to apply it to part of your traffic.

**Rule 3. Protected health information (PHI) never goes to an EFS workspace.** EFS is not a HIPAA-eligible service, and your Business Associate Agreement (BAA) does not cover it. Because of the workspace-wide reach described in Rule 2, no request or model inside that workspace is an exception.

**Rule 4. PHI workloads go to a separate organization.** That organization has HIPAA readiness turned on. The boundary here is wider than in Rule 2: it is an organization, where ordinary non-EFS traffic needs only a workspace. An organization with HIPAA readiness turned on can't get EFS.

**Rule 5. Check other platforms before arranging HIPAA readiness.** HIPAA readiness needs a BAA with Anthropic. On Claude Platform on AWS, a BAA on its own doesn't keep you from using EFS, but it does rule EFS out on two other platforms.